# Triage reference: status findings from `/ip-legal:portfolio --audit`

The audit mode of the portfolio skill, in the ip-legal plugin of Anthropic's claude-for-legal repository, reports problems in the register of IP assets. The findings below come from its deadline hygiene and registration gaps checks.

| Finding | Meaning | Follow-up |
|---|---|---|
| Deadline in `grace` | A surcharge applies | Act now to avoid lapse |
| Asset `lapsed`, not marked `abandoned` or `cancelled` | The status needs confirming | Revive the asset or update its status |
| No `next_deadlines` computed | Data is missing, or the skill does not know the jurisdiction | Fill in the data or mark the asset agent-managed |
| Trademark application filed more than 18 months ago, still `pending` | It may need a response to an action | Check status at the office |
| Patent filed more than 4 years ago, still `pending` | It is flagged as a registration gap | Run a prosecution check |

The first three rows appear in the audit output in this shape:

```
DEADLINE HYGIENE
  In grace: [N] — acting now avoids lapse
  Lapsed (not marked abandoned): [N] — confirm status
  Missing next-deadline computation: [N] — fill data or mark agent-managed
```

When a lapsed asset is not going to be revived, its status can be corrected in the skill's update mode. Run `/ip-legal:portfolio --update` and give an instruction such as "Mark TM-US-004 as abandoned." The skill tells Claude to change the asset's `status`, empty its `next_deadlines` and note the date on which it was abandoned.